Claude fast mode, requested with `speed: "fast"`, returns a `429` or `529` error when a request goes beyond what the mode can accept. Three things can be exceeded: fast mode's rate limits, its ramp limits, or its capacity. The rate limit is dedicated to fast mode and separate from standard rate limits. Ramp limits concern sharp increases in fast mode usage, and they can produce a `429` even below the rate limit.